Some bulk changes to Etsy listings are wanted later or overnight rather than right away. Price, tag and attribute changes for many listings can be set to go live on a day and at a time the seller picks, and planned changes can be shown and cancelled. The skill that provides this, in the Claude marketplace plugin Bulk Edit Listings for Etsy, is schedule-bulk-edit.